Access-denied errors in CloudTrail are a normal by-product of checking an AWS KMS key in Claude. For a key used with customer-managed encryption keys (CMEK), every check adds four of them. They are expected, so their presence after a check is not in itself a sign of a fault, and they can be filtered out.